Finding open meeting times through the Microsoft 365 connector for Claude, with a work or school account, takes the `Calendars.Read.Shared` permission and runs through `find_meeting_availability` or `outlook_find_available_time`. Looking up events needs `Calendars.Read` (`Calendars.Read.Shared` for a shared calendar) and uses `outlook_calendar_search`. Filtering messages by sender or date needs `Mail.Read` (`Mail.Read.Shared` for a shared mailbox) and uses `outlook_email_search`. All four tools only read data. When `MailboxSettings.Read` is granted, it supplies the user's time zone to tools handling dates or times.